An agent that is asked for the workflow behind an earlier run sometimes cannot produce it. In the Claude Managed Agents beta, printing a dynamic workflow depends on the text still being in the agent's context, as the API returns it nowhere. One sign that the text may be gone is a compaction event on the session's primary thread, named `agent.thread_context_compacted`.